**quick one: federated token + org:admin = can add a new org admin?**

No. On Claude Platform, a token minted through Workload Identity Federation (WIF) acts as a service account rather than as a user, and it can't invite admins to the organization, change them or remove them. Holding the `org:admin` scope doesn't lift that limit.

A related limit applies to non-human identities: a federated token can't set `organization_role` to `admin` on a service account either. What such a token can do through the Admin API is manage federation issuers and workspace-scoped federation rules, meaning those with `oauth_scope` set to `workspace:developer` or `workspace:inference`. Keep admin membership changes out of any job that signs in by federation.